At a property-management firm, the maintenance assistant's model name lives in one script, its instructions in a shared document, and its tool list in a developer's memory. The team wants one reviewed definition of the whole assistant.

The `anthropic_beta_agent` resource in the Anthropic Terraform provider (beta) provides it. An agent in Claude Managed Agents bundles three things: a model, a system prompt, and tools. The organization needs access to Claude Managed Agents.

```hcl
resource "anthropic_beta_agent" "assistant" {
  name = "quickstart-assistant"

  model = {
    id = "claude-opus-5-6"
  }

  system = "You are a concise, careful assistant."

  tools = [
    {
      agent_toolset_20260401 = {
        configs = [
          { web_search = { enabled = false } },
          { web_fetch = { enabled = false } },
        ]
      }
    },
  ]
}
```

Here `model` is an object whose `id` names the model, `system` holds the prompt, and `tools` lists `agent_toolset_20260401`, the built-in toolset. This example disables web search and web fetch.